**`client.messages.create` with tools and `auto`**

In the Anthropic Python SDK, `client.messages.create` sends a Messages API request. Passing `tools`, a list of tool definitions, together with `tool_choice={"type": "auto"}` offers those tools while letting Claude decide whether to use them.

```python
from anthropic import Anthropic

client = Anthropic()
MODEL_NAME = "claude-haiku-5-5"

response = client.messages.create(
    model=MODEL_NAME,
    max_tokens=4096,
    tools=tools,
    tool_choice={"type": "auto"},
    messages=[{"role": "user", "content": query}],
)
```

Here `query` holds the user's text, and `MODEL_NAME` selects Claude Haiku 5.5.